A program administrator, Olga, looks after an existing Zoom board for a volunteer network. She has no need for a new board and only wants to change the descriptive information attached to the one she has.

Among the eight tools on the Zoom Whiteboard MCP server, `update_a_whiteboard_metadata` is the one for this, because its purpose is to update a whiteboard's metadata. Of the rest, five create or generate whiteboards and two read them.

The Zoom plugin, a partner-built Claude plugin in Anthropic's knowledge-work-plugins repository, attaches a condition in its Whiteboard MCP guide. It lists `update_a_whiteboard_metadata` as available on the Whiteboard MCP surface and says to validate the request schema before use. For Olga, the schema check comes first: she confirms what input the tool accepts and then requests the update.